Tamara Kovacs manages a small property portfolio and keeps hearing colleagues talk about compounding risk across loans. She has read three explainers and watched two videos, and each time she feels she understands until someone asks a specific question. More explanations are not helping, because none of them finds where she goes wrong.

The Claude Academy use case "Map your understanding and build lessons from the gaps" describes a fit for this: a personal task in Claude that takes about 20 minutes. Claude Opus 5.5 traces confusion back to where it starts. It first maps what Tamara already grasps, then identifies the particular misconception sitting underneath, and builds personalized learning experiences around that misconception. To begin, she opens Claude and describes the concept she is stuck on along with the parts she does understand.